One email address, used for both organizations, is a detail to get right when preparing to test every Compliance API endpoint. The Claude Enterprise side is provisioned through an Anthropic representative, although the primary owner of an existing Claude Enterprise organization can turn on the Compliance API directly in claude.ai. The customer creates the Claude Console side at `platform.claude.com` with the matching address. Linking the pair under a shared parent completes the full Compliance API sandbox.